To get weather for several cities through tool calls issued in a single Claude response, a developer can say so directly in the request: "Please use parallel tool calls to get the weather for Paris, London, and Tokyo at the same time." A less explicit rewording works toward the same goal, such as preferring "Check the weather in Paris and London simultaneously." over "What's the weather in Paris? Also check London." Both are forms of user message prompting for parallel tool use.